`bluesky-conversation-boundary-review` is a review skill in the Bluesky Posts Skills plugin, made by Automations.app and listed in the Claude marketplace. It examines the audience boundaries proposed for replies, threads and quote posts, and it does so before a human publishes. While reviewing, it distinguishes the controls that are currently observed from preferences, keeping the two categories separate.